Extended thinking carries deprecated status for two models on the Claude API's Messages API: Claude Opus 4.6 and Claude Sonnet 4.6. The feature is the one requested with `thinking.type: "enabled"` and a `budget_tokens` value that Claude reasons against before answering. Its recommended alternative is adaptive thinking. Migrating means removing the budget, setting the thinking type to `"adaptive"`, and picking an effort level. The later Claude 4.7 models and their successors go further than deprecation and reject the setting with a 400 error.